The `slack-messaging` skill, in the partner-built Slack plugin of anthropics/knowledge-work-plugins, names two pieces of Markdown structure to avoid in Slack. Headers such as `## headers` are not supported, so the skill says to place bold text on its own line instead:

```
*bold text*
```

Horizontal rules written as `---` are also to be avoided, since Slack does not render them.